Researchers who want to watch live demos of Anthropic's AI workbench for science, and to hear its product team take questions in an open Q&A, have an on-demand webinar available to them. The workbench is Claude Science, and the subject of the session is how to accelerate scientific discovery. Anthropic titles the webinar "Claude Science AMA: How to accelerate scientific discovery."